A cURL call that manages members, invites, groups or custom roles in a Claude Enterprise (claude.ai) organization carries two headers: `anthropic-version` for the API version and `x-api-key` for the credential. The value in `x-api-key` has to be an Enterprise Admin API key, and its scopes must cover the specific Admin API request. Removing a member, for example, takes `write:members`.